**Q: Could someone list the Console clicks for creating the tunnel in the MCP tunnels quickstart? I'm writing a checklist for a new hire.**

For MCP tunnels on Claude Platform (research preview, so access must be requested first), the Claude Console steps are:

1. Open `platform.claude.com/workspaces/default/resources/mcp-tunnels`.
2. Use the workspace picker in the sidebar to select the intended workspace. Each tunnel belongs to a single workspace, so do this before creating anything.
3. Click **New tunnel** and type a name.
4. Do not switch on **Set up programmatic access**. The quickstart provisions credentials manually, so this option stays off.

Add one line at the top of the checklist: the new hire's Console role must be able to manage MCP tunnels.